A garden center chain blocks staff prompts to Claude that contain last season's price list, since it leads to outdated signage. The developer's first draft returns the matcher's label, `pl-old/3`, as the explanation. Shop managers can't tell whether the problem is their wording, their attachment or their account, so they resend the same prompt.

The check runs on Inference hooks, a Claude Enterprise-only feature in which Anthropic sends each governed request to the organization's AI security server for an allow or deny verdict. The `deny_reason` in a denial is what the blocked user reads, so it should name the change to make, such as which kind of content to remove. A scanner code that only the server's team can interpret is the pitfall. A working replacement reads: "Remove last season's prices and paste the current list instead." Text beyond 500 characters is truncated.